**Q: My process crashed halfway through a custom tool. After a restart, does the Python reference loop for Claude Managed Agents skip that call?**

It doesn't skip it. With the reference custom tool loop, which is the async loop that tracks calls from the session's own events so it can restart, a tool that was running when the process died gets run again.

Your tools therefore have to be safe to repeat. Write `call_tool`, the function you supply to execute a custom tool, so that a second run of the same call does no harm. A tool that adds a row to a table, for instance, should check whether the first attempt already added it.